**Our scripts manage tunnels through the Admin API at `/v1/organizations/tunnels`. Is that still the current way, or did something replace it?**

Those Admin API endpoints have been superseded. The replacement is the Claude API's Tunnels API, whose endpoints live under `/v1/tunnels`; archiving a certificate, for instance, is `POST /v1/tunnels/{tunnel_id}/certificates/{certificate_id}/archive`.

The endpoints at `/v1/organizations/tunnels` remain available during a migration window, so your scripts can keep calling them while you move over. When you switch, two conditions apply to the newer Tunnels API: it requires the `anthropic-beta: mcp-tunnels-2026-06-22` header, and it is in research preview, which means it may change without a deprecation period.